The team notes at a smart-thermostat company describe folders at the root of the Amazon S3 bucket connected to Claude. A new hire opens the bucket, finds the same folder names nested one level down under `safeguards-data/`, and can't tell whether the notes still hold.

They do. In customer-owned storage for Enterprise Frontier Safeguards (EFS, beta) on Claude Platform, a bucket that uses `safeguards-data/` applies the same deletion and version-protection rules to matching prefixes beneath it.

So `safeguards-data/slab-manifest/` builds up, since Anthropic's software never deletes objects there. Versions under `safeguards-data/slab/` can be permanently deleted only by the lifecycle rules, as long as versioning is on and the bucket policy keeps `NobodyHardDeletesSlabVersions`. The media-erasure role can permanently delete versions under `safeguards-data/media/`. Before a storage destination is deleted, `slab/` and `media/` must be empty in both places, at the top and under `safeguards-data/`.